Beatriz edits a gardening newsletter and is building a skill in Cowork. The tests have finished, and she would like to see the results herself before any rewriting starts.

The skill-creator skill from Anthropic's anthropics/claude-plugins-official repository requires exactly that order. In both Cowork and Claude Code, after running tests, Claude should always generate the eval viewer so the human can look at examples before Claude revises the skill. It must use `generate_review.py` rather than writing its own custom HTML. The instruction is given in capitals: "GENERATE THE EVAL VIEWER *BEFORE* evaluating inputs yourself." The aim is to get examples in front of the human as soon as possible.

The skill explains the emphasis: for whatever reason, it says, the Cowork setup seems to disincline Claude from generating the viewer after running the tests.